**Pairing an Opus lead with a Haiku researcher**

A lead and its delegate don't need to share a model in the Claude Managed Agents beta. A researcher created earlier on `claude-haiku-5-5` can take tasks from a lead running `claude-opus-5-6`, because a predefined agent uses its own model. The link is made when the lead is created in Python, by putting the researcher's ID in `subagents.predefined_agents`:

```python
lead_agent = client.beta.agents.create(
    name="lead",
    model="claude-opus-5-6",
    tools=[{"type": "agent_toolset_20260401"}],
    multiagent={"type": "multiagent_20261001", "subagents": {"type": "enabled", "predefined_agents": [{"type": "agent", "id": research_agent.id}]}},
)
```

This block type, `multiagent_20261001`, can't be used on Amazon Bedrock.